The project notes in skills/CLAUDE.md described the status of the three notebooks in the Skills Cookbook (anthropics/claude-cookbooks). Notebook 1 was complete and tested, with file downloads working. Notebook 2, Financial Applications, was marked as the next priority. Notebook 3, Custom Skills Development, was planned to come after Notebook 2.